A shipping-container leasing firm intends to pilot a safeguards beta in one small workspace, where an internal contract-lookup bot runs on Claude Platform on AWS. The change ticket says "impact: pilot workspace only," and the developer is ready to click through the agreement.

The ticket understates the impact. Accepting the terms for Enterprise Frontier Safeguards (EFS), which is in beta, changes more than the workspaces planned for it. The Compliance API turns on and starts recording activity for the organization, and also for any other eligible organization linked to the same Verification Portal profile. Acceptance also enables an Organization Admin to turn off Anthropic Human Review. The customer can't turn the Compliance API off in a Claude Console organization that has EFS, so the ticket should list the linked organizations before anyone accepts. Access alone doesn't turn EFS on for any workspace.